The `matter-workspace` skill is part of the product-legal plugin (Product Counsel) in Anthropic's `anthropics/claude-for-legal` GitHub repository. It manages matter workspaces, where each workspace holds the context of one client or engagement apart from every other, so that context from one matter does not leak into another. The skill describes itself as a "thin file-management layer." Its intended users are multi-client practitioners in private practice, whether they work solo, at a small firm or at a large firm.